# Choosing how a skill reaches colleagues in a Claude organization

A skill packages a workflow or capability for Claude. In Claude organizations, where organization-wide skill management is available on Team and Enterprise plans, a skill can travel from one person to others by four routes. They differ in who can start the sharing, where the skill shows up, and what recipients can do with it.

**Choose owner provisioning when everyone should have the skill.** Only owners can use this route. The owner uploads the skill directly, with no separate approval step, and it appears in everyone's skills list. Recipients can disable it but cannot remove it.

**Choose peer-to-peer sharing for specific colleagues.** Any user can share this way if sharing is enabled, and no owner has to approve. The skill lands in the recipient's "Shared with you" section, and the recipient can disable or delete it.

**Choose group sharing for a whole team.** Any user can do it if group sharing is enabled, again without owner approval. Each recipient finds the skill under "Shared with you." Group recipients have less control than peer recipients: they can disable the skill but not delete it.

**Choose publishing when a user's skill belongs in the organization library.** Any user can publish while the Publishing setting is on. Whether recipients can remove the skill depends on how an owner offers it.

Publishing is the only route that can involve an owner approving someone else's skill, and the setting decides whether it does. With "Requires review," an owner checks each skill and plugin first. With "Open," anything a user publishes goes straight to the organization library unreviewed and is available to everyone in the organization.